To get consistently formatted Excel, PowerPoint and Word files with complex functionality, Anthropic has Claude write Python scripts that build them, and it said the same results would be hard to reach by other means. This is the mechanism behind file creation in Claude.AI, which depends wholly on generated code. Anthropic described it as recently launched in its September 29, 2025 article on the Claude Agent SDK, where it served as an example of code generation.